**Q: When the merger-model skill reports breakeven synergies, that's measured at Year 3 once everything has phased in, right?**

No, the test year is Year 1. In the merger-model skill, part of the investment-banking plugin in Anthropic's anthropics/financial-services repository, breakeven synergies are the minimum synergies needed for the deal to be EPS-neutral in Year 1. EPS-neutral means that pro forma earnings per share show neither accretion nor dilution against the standalone figure. The pro forma EPS table does run from Year 1 to Year 3, but the breakeven calculation in Step 6 is defined on the first year.